`slack_read_thread` reads the contents of a Slack thread, and the `summarize-channel` command of the partner-built Slack plugin in anthropics/knowledge-work-plugins calls for it in step 3. Claude is told to apply it to any message that has a thread with replies. The command gives the reason directly: Claude reads the thread contents "so the summary captures threaded discussions."